The custom `pdf-processing` Agent Skill, not to be confused with the pre-built `pdf` Skill, is triggered by a bash read. When a user asks Claude, on a supported model such as `claude-opus-5-5`, to extract a PDF's text and summarize it, Claude runs:

```bash
cat pdf-processing/SKILL.md
```

The instructions enter the context window. The Skill also bundles `FORMS.md`, a form-filling guide, but this task involves no forms, so Claude leaves it unread and finishes with `SKILL.md` alone.